**`thread_not_found` before the 5 minutes are up**

`thread_not_found`, the 404 error code for a message thread (beta) that the Claude Messages API cannot continue, can appear well before the 5-minute expiry. One group of causes is a previous turn that the API did not store, for example one written by a fallback model or one that ended in a tool call cut off by `max_tokens`. Another is new messages that add something the stored conversation can't take, such as the first image in a conversation that had none so far.